The Superhuman Docs plugin for Claude has separate tool groups for documents and for pages. Its three document tools are `document_create`, `document_delete` and `document_outline`. Its four page tools are `page_create`, `page_update`, `page_delete` and `page_describe`. All seven are named in the plugin's Claude marketplace listing, among 24 tools in total.